A data scientist on a Mac can't reach the lab's analysis server from Claude Desktop. The error card tells him to ask IT to fix the configured SSH program, and the lab's administrator is puzzled, because she never pointed the app at any particular program.

Claude Desktop can show "Ask your IT team to fix the configured SSH program" even when `sshClientPath`, the setting that names an SSH client, isn't set. On macOS or Linux, the card appears when there is no `sshClientPath`, `sshTransport` is set to `system-openssh`, and the device can't start its own `ssh`. In that case the problem is the computer's own `ssh`, not a custom path. The administrator selects **View details** on the card to see the program's path and looks into why the Mac can't start it.